Before pitching new ad concepts to a furniture client, a freelance copywriter wants to study what competing brands are running. She would also like to read the words spoken in ads and see how audiences break down by group.

Motion's marketplace listing for the Motion Creative Analytics plugin covers each of these needs. The plugin connects Claude to Meta ad data, and Motion says users can research competitor ad libraries, meaning collections of rival brands' ads, "for trends and inspiration." It also gives access to demographic breakdowns, creative transcripts and performance reports. Several listed tools have names that match: `get_workspace_competitors`, `get_inspo_creatives`, `get_demographic_breakdown`, `get_creative_transcript` and `get_reports`. The copywriter adds the plugin through the "Add to Claude" button on its page in the Claude marketplace.